Rafael trimmed his Python agent down to an explicit list of tools, and since then it hasn't used any of his packaged procedures, even though he enabled all of them in the options.

The missing piece is the Skill tool, which Claude uses to invoke Agent Skills in the Claude Agent SDK. Setting the `skills` option makes the SDK add the enabled skills to `allowedTools` automatically, so that part needs no work. An explicit `tools` list is a separate matter: when you pass one, it has to include `"Skill"` so that Claude can invoke skills.

```python
options = ClaudeAgentOptions(
    skills="all",
    tools=["Read", "Bash", "Skill"],
)
```

The same rule applies to the `tools` option in TypeScript.